**Client-side and server-side tools: two layers of cost**

Pricing for tool use on the Claude API has a token layer that applies to every request and a usage layer that applies to some tools.

The token layer covers the total input tokens sent to the model and the output tokens it generates. Tools enlarge it in three ways: the `tools` parameter carries names, descriptions and schemas; `tool_use` content blocks appear in requests and responses; and `tool_result` content blocks appear in requests. For client-side tools the token layer is the whole price, identical in structure to any other Claude API request.

The usage layer belongs to server-side tools, which can add charges tied to how they are used. Web search illustrates this: it charges for each search performed, on top of tokens.

Code execution shows that the usage layer can depend on which other tools are present. If a request includes `web_search_20260209` (or later) or `web_fetch_20260209` (or later), its code execution calls carry no charge beyond standard input and output token costs. A research assistant that fetches a page with `web_fetch_20260209` and then analyzes it with code pays only for tokens, because web fetch also has no additional charge. Without either tool, code execution is billed by execution time.

The response's `usage` object reports both layers. Token counts sit at its top level, and code execution usage sits under `server_tool_use`:

```json
{
  "usage": {
    "input_tokens": 105,
    "output_tokens": 239,
    "server_tool_use": {
      "code_execution_requests": 1
    }
  }
}
```

Here `input_tokens` and `output_tokens` feed the token layer, while `code_execution_requests` records one use of the code execution tool.